# Zoom Contact Center Inbox Scopes in the Zoom Plugin's Reference

The Zoom plugin in Anthropic's `anthropics/knowledge-work-plugins` repository is a partner-built Claude plugin for planning, building and debugging Zoom integrations. One of its files, `partner-built/zoom-plugin/skills/oauth/references/granular-scopes.md`, pairs Zoom API endpoints with granular OAuth scopes, the scope strings listed for individual endpoints. For the Contact Center groups Inboxes, Logs, Messaging, Notes, Operating Hours and Queues, scopes generally take the form `contact_center:<action>:<resource>:admin`. The action is read, write, update, delete or, in one case, patch.

Inboxes show the pattern clearly. The reference assigns `contact_center:write:inbox:admin` to creating an inbox and `contact_center:delete:inbox:admin` to deleting inboxes. Getting an inbox, or its email notification list, falls under `contact_center:read:inbox:admin`, and updating either the inbox or an email notification falls under `contact_center:update:inbox:admin`. Listing inboxes has its own resource name: `contact_center:read:list_inboxes:admin`.

Messages inside inboxes are a separate resource. Both the account-wide message list and the list for one inbox use `contact_center:read:inbox_messages:admin`. Deletion depends on number: several messages are removed under the plural `contact_center:delete:inbox_messages:admin`, and a single message under the singular `contact_center:delete:inbox_message:admin`.

Access to an inbox is granted to users or to queues. An inbox's users are read with `contact_center:read:inbox_user:admin`, assigned with `contact_center:write:inbox_user:admin` and unassigned with `contact_center:delete:inbox_user:admin`. Queue access is assigned with `contact_center:write:inbox_queue:admin` and removed with `contact_center:delete:inbox_queue:admin`, but the read scope changes name to `contact_center:read:list_inbox_queues:admin`.